**I'm developing a Claude Code plugin in a marketplace folder on my laptop. I assumed every plugin gets copied into a cache. Is Claude Code running the cached copy or my working files?**

That depends on how the marketplace was added and how the plugin is listed. When you added the marketplace from a local path, and that marketplace lists the plugin by relative path, Claude Code loads the plugin in place from its source directory rather than from a cache copy.

If your setup meets both conditions, the files being loaded are the ones in your working directory. Installed plugin versions are otherwise normally kept under `~/.claude/plugins`, which `claude plugin` commands manage.